# Upgrade note: wrapper behavior at Claude Code v2.1.281 and v2.1.309

Platform engineers who run Claude Code self-hosted environments (public beta, Team and Enterprise plans) should recheck their wrapper scripts when a runner crosses either of these versions. A wrapper is the executable that the runner starts instead of Claude Code, and the child is the Claude Code process it launches.

## From v2.1.281: system prompts arrive as files

Before v2.1.281, the runner passed the control plane's prompts as `--system-prompt <text>` and `--append-system-prompt <text>`. Runners on v2.1.281 or later write each prompt to a file in the session's config directory, `CLAUDE_CONFIG_DIR`, and pass `--system-prompt-file <path>` or `--append-system-prompt-file <path>`.

A wrapper or `command` hook must not drop or rewrite these flags, since a session missing one runs without the instructions sent for it. This line forwards them:

```bash
exec "$CLAUDE_RUNNER_CLAUDE_BIN" "$@"
```

Adding a second `--append-system-prompt-file <path>` after `"$@"` does not combine two files. The flag holds a single value and Claude Code keeps the last occurrence, so your file displaces the server's appended instructions. Team instructions can go in the runner image's `CLAUDE.md`, which the runner seeds into each session's user-level config on top of what the server sends.

## From v2.1.309: two reserved descriptors and a liveness variable

File descriptors 4 and 5 are now reserved for the child, and a wrapper must neither close nor reuse them. Shift any such use, like a saved stdin, to a number from 6 to 9. Earlier versions leave that range free as well.

With v2.1.309 or later on runner and child, the runner sets `CLAUDE_RUNNER_ALIVE_EVERY_MS`, the interval in milliseconds at which the child reports that it's alive when a turn starts before it initializes. If a rebuilt environment omits it, the runner can release the session mid-turn, logging `no child output for <n> — releasing`.